A bundled executable script in an Agent Skill works alongside the Skill's instruction files. An instruction file references the script, and Claude can run it without loading the script's contents into context. In a PDF Skill, for example, `pdf/forms.md` tells Claude to run this command from the file's own directory when the PDF has fillable form fields:

```bash
python ./extract_fields.py <input.pdf> <fields.json>
```

The path `./extract_fields.py` refers to the file `pdf/extract_fields.py`.